# Full content as a superset of Metadata only

Full content, one of two content modes in Claude OpenTelemetry tracing, keeps everything that Metadata only exports, such as timing, status, and token counts, and adds model prompts and responses. That extra text supports three tasks: seeing why a run failed or was slow, reading whole conversations, and building evals from real traces. One exception applies. When an organization has a HIPAA or FERPA data-handling restriction with Anthropic, its destinations export only metadata even with Full content selected.